**Q: My company keeps its analytics in Qlik Cloud. Am I right that there's a Qlik listing for Claude that hooks into our own tenant?**

Yes. The Claude Marketplace has a listing named Qlik, at claude.com/marketplace/plugins/qlik, and it connects Claude to your Qlik Cloud tenant. The listing states its purpose as letting you work with trusted, governed data and analytics, and its tagline reads "Unlock the power of your trusted data from Qlik." The page carries an "Add to Claude" link. The listing calls the integration Qlik MCP, and it describes work that ranges from searching apps and datasets to building dashboards and managing governed assets.